Stage managers at a regional theatre use a tool that drafts each day's rehearsal schedule. The drafts are well written but ignore house habits: breaks fall at the wrong times, and understudies are left off. The prompt says only "draft tomorrow's schedule in our usual style."

Claude has never seen that usual style. For current Claude models, including Claude 4.6 and later models and Claude Haiku 4.5, it helps to picture Claude as a brilliant employee who has just joined and lacks context on your norms and workflows. Results improve with the precision of the explanation.

The developer therefore writes what a new hire would be told on the first morning:

```text
Draft tomorrow's rehearsal schedule. We break for ten minutes every hour. List understudies beneath each lead. Put lighting work last.
```